**The 3,500 code point limit on relayed approval text**

Up to 3,500 code points of a tool call's summary or arguments pass intact from Claude Code v2.1.211 or later to a channel server relaying an approval prompt. The `description` summary is measured against that limit, and each top-level field within `input_preview` is measured on its own, with the structural quotes of the JSON preserved. Past the limit, the middle is removed while the beginning and tail survive, which keeps a long command's ending visible. The gap is shown as `⋯ N code points elided ⋯`. Channels are MCP servers, in research preview.